An app that streams replies from the Claude Messages API can decide what its user sees if a reply breaks off midway: the words already received stay on screen, and Claude is asked to complete the answer. Getting there requires storing each piece of text on arrival and catching the errors that come with the break, whatever the programming language. The break may have several causes, among them a dropped connection or an error event that the API sends while usage is high. Such an occasional break is called a stream interruption.